Builds that depend on Anthropic's public beta Rust crate `anthropic` can be made faster and lighter on memory by leaving out one default feature:

```sh
cargo add anthropic --no-default-features --features rustls,log
```

This install keeps TLS through `rustls` and log forwarding through `log`. What it gives up is the group of Managed Agents methods on `client.beta()`, namely `agents`, `sessions`, `environments`, `deployments`, `deployment_runs`, `vaults`, `memory_stores`, `dreams` and `tunnels`. Code that uses any of those nine needs the omitted feature, `managed-agents`, which is on unless you disable it.